When Claude reaches a login page in Claude in Chrome or in Claude Desktop's built-in browser, it may ask for the user's sign-in details in a way meant to keep the password out of the chat. This can happen on a single sign-on page or in the middle of a scheduled task. The mechanism is called the secure sign-in form. Some risk remains even when it's used, and it isn't available in every organization.